The head of a volunteer food bank is moving his drivers, sorters and shift leads into one shared workspace. He knows how the group operates day to day but has no idea how to arrange it on screen, and he does not want anything created until he has agreed to it.

The ActVox plugin for Claude offers a slash command that follows this sequence:

```
/actvox-setup
```

The command starts by interviewing the user about how the team works. It then proposes a structure for the ActVox workspace, and it builds that structure only after the user says yes. For the food bank, that means describing how shifts and deliveries run, reading the proposal that comes back, and approving it if it suits the group. The building step waits on his yes.